A developer building a website migration agent on Claude Fable 5.2 wants it to speak up when it has been quiet too long. Her loop counts steps without readable output, but the counter climbs even on steps where the model wrote an update.

Counting silent steps is an effective approach: the harness (the code that runs the agent loop) tracks consecutive tool-calling steps that contain no `text` block and no `thinking` block with text, and appends a reminder after several in a row. The count depends on `thinking.display`, though. Claude Fable 5.2 returns its between-tool updates as `thinking` blocks, and at the default `"omitted"` every `thinking` block is empty. She should count with `display` set to `"updates"` (beta, `thinking-display-updates-2026-08-18` header) or `"summarized"`. Appending the reminder requires a platform that supports mid-conversation system messages.